A coding-agent developer named Tomasz merges two kinds of instruction bundles into one list: folders on the user's disk and ones fetched from remote servers. To keep prompts tidy, he strips out where each came from, so the model sees identical blocks.

SEP-2640, the Skills Extension for the Model Context Protocol (MCP), created 2026-04-23 with Final status, prohibits this. A skill is a directory with a `SKILL.md` of workflow instructions. When a skill arrives over MCP, the host application MUST tag its content with the originating server's identity at the point it enters model context, and MUST NOT pass it off as indistinguishable from a local filesystem skill.

The reasoning is that the model, not the host, decides whether to follow a skill's instructions. Remote skill content must be treated as untrusted input, and without the origin that requirement cannot be enforced at the layer that acts on it.